**Q: In our deployment the machine that runs the browser can't see the caller's disk. My understanding is that the Claude Messages API's file upload tool offers `document_ids` for exactly this case. Right?**

Right. `BrowserFileUploadInput`, the input of the `file_upload` browser tool, has two ways to name files. The `paths` array lists file paths on the browser executor's filesystem. The `document_ids` array holds references to files that the harness has staged, and it is meant for deployments where the browser executor cannot read the caller's filesystem.

Each field is an optional array of strings or null, but at least one of the two is required. Both have `minItems: 1`, so an array must contain at least one item when it is given.